Who does a step, who owns it, who to ask and who to tell are four separate questions, recorded as the roles Responsible, Accountable, Consulted and Informed respectively. A table with one row per process step and a column for each role is the RACI matrix. It appears in the standard operating procedure (SOP) template used by the `/process-doc` skill of the Operations plugin in Anthropic's anthropics/knowledge-work-plugins repository.